**Task, definition of done and retry budget in one event**

One event can hand a Claude Managed Agents session its task, its definition of done and its retry budget together, and the agent begins at once. Retries are set by `max_iterations`, which defaults to 3 and caps at 20. The rubric is inline text, or a `file_id` from a prior upload to the Files API (`POST /v1/files`, out of beta, no extra beta header).

```bash
EVT=$(jq -n --rawfile task first_prompt.txt --rawfile rubric outcome.md \
  '{type:"user.define_outcome", description:$task,
    rubric:{type:"text", content:$rubric}, max_iterations:3}')
```

Posted to the session's `/events` endpoint, this is `user.define_outcome`, the launch-your-agent skill's default kickoff.